From your app's side, the exchange looks like this: you hand the agent a task, send a second message minutes before the slow tool behind the task has finished, get a reply to it, and later receive the answer to the task. Behind the scenes, the agent launched a script (short code run on Anthropic's servers) that called the tool, received the result and passed its output to the agent. This is the usual flow of async tools, a beta feature of Claude Managed Agents.